A project manager is estimating the work needed to start retrieving records of her company's agent and coding sessions with Claude. Her draft plan has lines for obtaining a new credential and building a new connector.

Both lines can go if the company already uses Claude's Compliance API. Anthropic said on August 11, 2026 that coverage for Claude Cowork and Claude Code is included with the Compliance API and uses the organization's existing Compliance Access Key, with no separate integration to build.

The next step depends on the organization's current state. If the Compliance API is already enabled, the team queries the new session endpoints directly. If it isn't enabled yet, the team reviews the Compliance API documentation to enable it. Her first task is to find out which case applies to the company.